# Design note: a script that sets the Compliance API state

This note covers the decisions behind a small script that applies a desired value, `enabled` or `disabled`, to an organization's Compliance Settings. It calls the Claude API's beta endpoint `POST /v1/organizations/compliance_settings`.

**Send the desired state unconditionally.** Setting `state` to its current value is a successful request that changes nothing. The script therefore needs no branch for "already enabled" or "already disabled", and an unchanged resource is a normal outcome.

**Write the short form, read the long form.** The body may be `{"state": "enabled"}` or `{"state": "disabled"}`, because the string shorthand is accepted in place of `{"type": "enabled"}` or `{"type": "disabled"}`. The shorthand makes the body easy to build from one variable. Responses always use the canonical object form, so the script compares its input with the `type` inside the returned `state`.

**Treat disabling as refusable.** If the organization has a feature that requires the Compliance API, a `disabled` request that would turn the API off can come back as HTTP 400 with `error_code` `compliance_api_in_use`. The script prints the error message in full, since the message identifies the feature.

**Branch on the error code.** Failure handling reads `error.details.error_code` from the response body. It has a case for `compliance_api_in_use` (400), a case for `sandbox_egress_restricted` (403), and a fallback for the general HTTP errors that any method can return.

**Leave provisioning out of the failure model.** Compliance settings are never disabled by automated provisioning, so the design includes no step to guard against provisioning switching the Compliance API off.